Priya is a backend architect who has spent years reading API design documents at a logistics company. She wants to give something back to the Model Context Protocol (MCP), an open source project, but she has no fix or feature of her own to submit.

Reviewing suits her. The project lists the review of open Specification Enhancement Proposals (SEPs) and draft specification pull requests among the ways to help beyond changing the specification, docs or SDKs. A SEP is the route that a change to the protocol itself must take.

Both kinds of work are in the specification repository, https://github.com/modelcontextprotocol/modelcontextprotocol. Only members of the `modelcontextprotocol` GitHub organization can open pull requests there, but Priya needs no invitation or role to comment on one. She can pick an open proposal, read it and leave her feedback.